An engineer inherits a billing application whose original authors have moved on, and she fears that one small edit will break something next door. T-Mobile's teams face similar complexity across thousands of systems, and Anthropic's December 17, 2026 article described their first step. Instead of relying solely on engineers' knowledge of individual systems, they start by asking Claude to build a knowledge graph, which is a map of how a system works and what it connects to. Before changing any code, they use that map to understand how neighboring applications behave and to identify dependencies. The order matters because even a seemingly simple change can have implications across multiple applications. Most of this work at T-Mobile happens in Claude Code, directly in the terminal where engineers already work.